**No `setup` service in the Compose file**

A print shop chain runs an MCP tunnel for Claude Enterprise with Docker Compose, giving Claude access to its job queue server. A new office router sends outbound traffic through an HTTP forward proxy. The developer opens `docker-compose.yaml` to add the proxy's address and finds that the `setup` service is gone.

A predecessor deleted it in order to use the shop's own server certificate. In that case `setup` is skipped, and only `tunnel-client` changes. The line goes under that service's existing `environment` key.

An install that still has both services needs the line twice. The `setup` service gets a new `environment` key to hold it:

```yaml
tunnel-client:
  environment:
    HTTPS_PROXY: http://proxy.example.corp:3128
setup:
  environment:
    HTTPS_PROXY: http://proxy.example.corp:3128
```

The excerpt shows only the relevant keys. The address starts with `http://`, and `HTTP_PROXY` stays unset.